Sticking to the prepared agenda, insisting on accurate minutes that reach every participant, and taking antitrust questions about a meeting to one's own counsel are required of everyone who attends a Model Context Protocol project meeting. The duties hold for conference calls and other project-related or sponsored forums too. They are set by the MCP Antitrust Policy, which calls such gatherings Project Meetings.